A weather-alert startup's onboarding note says only "install the anthropic package," and new hires on different stacks keep guessing at names. The bare name is correct for just three of Anthropic's eight official client SDKs, so the lead engineer replaces the note with exact identifiers:

| SDK | Package | Where |
| --- | --- | --- |
| Python | `anthropic` | PyPI |
| Ruby | `anthropic` | RubyGems |
| Rust (beta) | `anthropic` | crates.io |
| TypeScript | `@anthropic-ai/sdk` | npm |
| C# | `Anthropic` | NuGet |
| PHP | `anthropic-ai/sdk` | Packagist |

Go developers use `github.com/anthropics/anthropic-sdk-go/v2`, and Java developers use `com.anthropic:anthropic-java`. Two near-matches deserve attention. The TypeScript and PHP names differ only by the leading `@`, and the C# package starts with a capital letter. For Python, Ruby and Rust, the registry determines which SDK the shared name `anthropic` refers to.